**Skills, MCP Server and `af` CLI in Astronomer Data Agents: A Comparison**

The Astronomer Data Agents plugin for Claude contains three components for working with Apache Airflow, where pipelines are defined as DAGs (directed acyclic graphs). The table sets out what the plugin's marketplace listing says about each one.

| Component | What it is | What it covers |
|---|---|---|
| Skills | 22+ specialized skills for Claude | Authoring DAGs with best practices, debugging pipeline failures, tracing data lineage, profiling warehouse tables, managing local and cloud deployments |
| Airflow MCP (Model Context Protocol) server | Full REST API integration | DAG management, triggering, task logs, system health monitoring |
| `af` | A CLI tool for terminal-based Airflow interaction | Listing DAGs, triggering runs, inspecting task logs, checking environment health |

The MCP server and `af` overlap closely in subject. Both deal with DAGs, with triggering, with task logs and with health. They are described differently, however: the listing presents the server in terms of its REST API integration, while it presents `af` as a set of terminal commands that can be used without leaving the coding session.

Skills have the broadest stated reach of the three, since the listing says they span the full data pipeline lifecycle, including lineage tracing and table profiling, which it does not name among the functions of the server or the CLI. A skill starts in one of two ways: automatically, based on the user's prompt, or when the user triggers it directly.